**Q: So I built the Atlassian gateway bundle in Claude Tag, added the custom connector for our scoped token, clicked Connect, and Claude still can't use it in any channel. Did I skip something?**

You most likely haven't chosen where the bundle applies. A new Claude Tag bundle applies nowhere until you add places to it, so no channel can use the token yet. On the bundle's page:

1. Under **Where it applies**, click **Add place**.
2. Choose a workspace or channel under **Where**.
3. Click **Add**.
4. Click **Save changes** to save the places.

To check the result, start a new thread in a channel where the connector is on and ask Claude to fetch one issue:

```text
@Claude can you read PROJ-123 from Jira?
```